**Q: My understanding is that the Binder Gauntlet use case assumes the design software runs on our own hardware or tenant. Is that right?**

Yes. The template declared use case in Anthropic's Binder Gauntlet guide (anthropics/life-sciences on GitHub), the statement of intended work that the access program reviews traffic against, specifies "compute we control". It gives three bracketed options: a Kubernetes cluster with GPU nodes in the organisation's own tenant, an on-premises Slurm cluster, or GPU workstations. The users it describes are named protein engineers, computational biologists and structural biologists. They use the program's model from Claude Code to drive open-source protein-design and structure-prediction software, working in interactive sessions in which the GPU steps run as batch jobs on that compute.